**Q: We do intercompany recs as well as bank recs. I believe the reconciliation skill in Claude's Finance plugin covers both. Can you confirm?**

Confirmed. The `reconciliation` skill in the Finance plugin for Claude is used for bank reconciliations and for intercompany reconciliations, and also for GL-to-subledger reconciliations. GL stands for general ledger. The skill reconciles accounts by comparing GL balances to subledgers, bank statements or third-party data. The plugin's listing adds a condition that holds for these reconciliations as for everything else it produces: qualified financial professionals should review outputs before they are used in reporting or filings.